The team running a language-tutoring app on Claude Platform wants to look over what a learner typed and what the tutor replied. They have turned on Enterprise Frontier Safeguards (EFS), which is in beta, and need to know which of its stored data a person can open.

The category that fits is the Transcript. EFS defines a Transcript as a readable copy of a prompt and response, meant for the customer's team to read. It differs from Sealed Safety Data, which holds prompts, responses, and model reasoning encrypted in Anthropic's format, and from Safety Correspondence, which never holds prompts and responses.

Transcripts can go into customer-owned storage, a bucket in the team's own cloud account. On Claude Platform that choice is optional for Transcripts, so the tutoring team decides whether to use its bucket for them.